`data/own-ca/` holds the certificate authority (CA) files that you supplied to a Docker Compose install of a Claude Enterprise MCP tunnel. This command overwrites them with the new CA and runs setup. Run it from the deployment directory, on the first host if you added hosts, with `/path/to` as the new CA's directory.

```bash
sudo install -m 0400 -o 65532 -g 65532 /path/to/ca.crt /path/to/ca.key data/own-ca/ &&
  docker compose run --rm -T setup
```

Only before the first run, put the old `ca.crt` in your secrets manager with the old `ca.key`. Keep both until the old CA is revoked, because going back needs them.